**Q: A friend told me that you need an individual account on either Max or Ultra to get a Claude username, and that the whole thing is still in beta. Is that right?**

Yes, that matches Anthropic's changelog entry of December 15, 2026. Claude profiles and usernames are in beta, and they are included with two plans, Max and Ultra. The entry lists the account type as Individual. The username is a unique @name that you pick, and the profile is your own page on claude.ai for sharing artifacts. Max was the plan added on that date, joining Ultra.